# How to Log Kensho Searches in the earnings-preview-single Skill

The `earnings-preview-single` skill, part of the S&P Global plugin in `anthropics/financial-services`, gives Claude a fixed routine for saving research from Kensho Grounding's `search` tool. These steps show it for the last two of the five Phase 4 queries, news and sector.

**1. Run the news query.** Search "[TICKER] [company name] recent news developments". The skill marks this search mandatory. Keep material news from the last 60 days: M&A, product launches, executive changes, regulatory actions, partnerships, legal developments, tariffs, or any event that could affect the upcoming earnings print or forward guidance. Note the date, headline and potential earnings impact of each item.

**2. Write before searching again.** Append the results to `/tmp/earnings-preview/kensho-findings.txt` at once. Do not hold them until every search is finished.

```
=== SEARCH: "[query used]" ===
DATE_RUN: [today's date]
CATEGORY: [estimates|analyst_ratings|risks|news|sector]

FINDING_1: [key finding or excerpt]
URL_1: [source URL from search result]
SOURCE_1: [publication name, date if available]
```

The header holds the query, the run date and one of five categories. Each relevant result then gets an excerpt, a URL and a publication name, with a date where one is available.

**3. Fill in the URL line every time.** The skill says each Kensho result carries a source URL that points to the underlying article, report or data page, and recording it beside the finding is required.

**4. Run the sector query.** Search "[company industry/sector] sector outlook trends" and record sector-level tailwinds and headwinds, macro data and competitive dynamics.

**5. Append again.** Add a new block to the same file immediately, this time under the `sector` category.